"I put it in `.env` and restarted, so why can't the server see it?" asks a developer on a bike-share support agent who is adding a new credential.

In the Docker Compose stack for self-hosted Claude Managed Agents, the server container receives only the variables named in the `environment:` list of the `cma-server` service in `docker-compose.yml`. A restart also doesn't reread `.env`. Passing another variable takes these steps:

1. Add the variable's name to that `environment:` list.
2. Set its value in `.env`.
3. Run `docker compose up -d`.

An upgrade replaces `docker-compose.yml`, so the name must be added again in the new release's file before its stack starts. This route is for credentials. Unless the documentation says to, don't set a variable for a setting that belongs in the settings file.